**Q: I just set up my weekday reminder for AI Fluency for Scientists. How can I tell that it really took?**

Go and find the first reminder. The "Set a daily reminder" lesson in Claude Academy's AI Fluency for Scientists (beta) course makes this check its final step and names two places to look: your calendar, or under Scheduled in Claude's sidebar. Once you have found the first reminder there, you know it is set. If you later miss a day of the course, pick up where you left off.